**Token usage on `anthropic.model_request`**

Each `anthropic.model_request` span, the Claude API's OpenTelemetry record of one run of a model, has the token usage attributes. The span for the API request, for example `anthropic.messages.create`, has these attributes too, as a total. That total covers only the model requests directly under the request span. A model request nested deeper, such as one under a tool span, is not counted in it.